A release freeze keeps a public-transit journey planner on its current dependency versions for a month. Meanwhile the Claude API is returning a property the team wants, and their Go structs have no field for it.

The data hasn't been discarded. Response structs in the Anthropic Go SDK have a `JSON` metadata field that includes `ExtraFields`, a `map[string]respjson.Field` containing any properties in the JSON response that the struct doesn't specify. It suits this case of an API feature not yet present in the SDK:

```go
body := res.JSON.ExtraFields["my_unexpected_field"].Raw()
```

Here `res` is the response struct, and `my_unexpected_field` stands for the property's real JSON key. `.Raw()` returns the raw JSON value, which the planner can decode into a small type of its own until the freeze ends.